A vice president reviewing a junior's valuation clicks through the cells and finds typed numbers in several places. He needs a rule for which of them are legitimate and which should have been calculated.

The dcf-model skill in Anthropic's financial-services repository supplies one. It permits only three kinds of hardcoded numbers in a discounted cash flow model. The first is raw historical inputs. The second is assumption drivers: growth rates, the inputs to WACC (weighted average cost of capital) and the terminal growth rate. The third is current market data, such as the share price and the debt balance.

Under this rule, last year's reported revenue or today's share price may be typed in, while a projected margin, a discount factor or a present value must be a live Excel formula so the model updates when an assumption changes.